**Claude Desktop closes on Windows and doesn't come back**

A Windows user who accepts a newer Claude Desktop version from the sidebar may see the app close and stay closed. Windows may launch the newer version after the close, and when it doesn't, opening Claude Desktop by hand brings up that version. This behavior belongs to third-party (3P) deployments that install from the `.msix` package, set `disableAutoUpdates` to stop automatic updates, and deliver versions with their own tools. The sidebar item that starts the sequence is **Relaunch to update**.